Strict tool use is a stable Claude API feature that you turn on by setting `strict: true` on a tool definition. A tool definition describes a function that Claude can call, including a JSON Schema for its arguments. With the flag set, Claude's tool inputs follow that schema, so the function behind the tool receives correctly typed arguments.

```json
"strict": true
```